**Release status of message threads**

Message threads, the Claude Platform feature that keeps a Messages API conversation on the server for a short time so later requests send only new messages, are in beta. That status is the same on every supported model. Whether a request targets `claude-opus-5-6`, `claude-sonnet-5-6`, `claude-haiku-5-5` or another supported model, threads are a beta feature, and the request needs the beta header `message-threads-2026-08-12`.